**Which image does the MCP tunnel proxy use, and where does it want its config and certs mounted?**

In the Docker Compose quickstart for MCP tunnels on Claude Platform (research preview), the `mcp-proxy` service pulls `us-docker.pkg.dev/anthropic-public-registry/images/mcp-proxy`, pinned by sha256 digest:

```yaml
mcp-proxy:
  image: us-docker.pkg.dev/anthropic-public-registry/images/mcp-proxy@sha256:d243d30642d39857a0579e465cb3b9bf3ae7c1141e83143bb6856777a31467a5
  volumes:
    - ./config/mcp-proxy.yaml:/etc/mcp-gateway/config.yaml:ro
    - ./data:/data:ro
  restart: unless-stopped
```

Both mounts end in `:ro`, so they are read-only. Watch the first one: the host file is named `mcp-proxy.yaml`, but inside the container it appears as `/etc/mcp-gateway/config.yaml`. The second mount exposes your local `data` directory, which holds `tls.crt` and `tls.key`, at `/data`.